**`categorical_covariate_keys` versus `batch_key` in scVI setup**

`categorical_covariate_keys` is an argument of `scvi.model.SCVI.setup_anndata` that can carry the batch column instead of `batch_key`. The scvi-tools troubleshooting guide in Anthropic's Bio-Research plugin (anthropics/knowledge-work-plugins) describes it as less aggressive than `batch_key` and suggests it against over-correction, the case where integration removes so much variation that biological signal is lost.

```python
scvi.model.SCVI.setup_anndata(
    adata,
    layer="counts",
    categorical_covariate_keys=["batch"]  # Less aggressive than batch_key
)
```